**Q: Couldn't I dodge thinking invalidation by giving a modified tool a fresh name and retiring the old one?**

That rename-and-withdraw approach exists, but it is rarely worth the effort. On Claude API models with preserved thinking (Claude Sonnet 5.5 and later, among others), each thinking block's signature records the set of `tools`, so changing that set mid-conversation invalidates earlier reasoning. Two cases lack a natural append-only form, meaning one that leaves sent content untouched: a tool whose definition changes under the same name, and a connector that re-lists its tools. The `inline-tools-2026-09-15` beta supplies an append-only form for both; confirm availability on your platform first. If you can't use it, measure the cost, set `prefix_mismatch_behavior` explicitly, and log the outcome.